A data analyst's Rust client calls an MCP server for rainfall readings. The call succeeds and the numbers are visible in her debugger, yet the message that goes to Claude is blank. Her code forwards only text blocks, and this server sent none.

A structured tool result in the Model Context Protocol SHOULD also carry its serialized JSON in a text block. That is a SHOULD, not a guarantee, so a client can't rely on it. The Rust client in the "Build an MCP client" tutorial (docs version 2026-07-28) adds a fallback after joining the text blocks into `payload`:

```rust
if payload.is_empty() {
    if let Some(structured) = &tool_result.structured_content {
        payload = structured.to_string();
    }
}
```

When text blocks are absent, Claude gets the serialized `structured_content` rather than an empty result. When they supply text, that text is what gets forwarded.